In Step OC-7 of the `tres-wallets-upload` skill (TRES Finance plugin for Claude Code), Claude follows rules for chunking and for handling results. A batch of more than 100 on-chain wallets is split into chunks of 50, and `updateBatchInternalAccounts` is called for them sequentially. Afterwards Claude parses `validationResults` and shows the user any `issueType` or `errorMessage`, reports the success count and any failures, and offers to retry just the wallets that failed.